**Q: Our agency has an internal ticketing tool. Is there a way for staff to have Claude work with it from Claude Desktop, without each person setting something up?**

Yes. In Claude for Government this is what a connector is for. A connector links Claude to an external service, either your agency's own or a vendor's. That service has to run a Model Context Protocol (MCP) server, which is a standard way for a service to publish tools that Claude can call. A tenant administrator or organization owner adds the server once, and Claude for Government delivers it to the products they select, such as Claude Desktop. An internal search service would be connected the same way.